Signing keys stay on your side in Claude Platform OAuth, which is in beta. A service inside your infrastructure signs the short-lived JWTs that your back end uses and exposes the public keys in a JWKS (JSON Web Key Set). Anthropic accepts those JWTs after your organization registers the service through Workload Identity Federation in the Claude Console. That service is the identity provider, a role that Anthropic never fills.